**I'm building internal dashboards and automation around Claude Enterprise. Which interface covers what?**

Four options cover different ground:

- **Analytics API**: engagement, adoption, and cost data. Only your Primary Owner can turn it on and create the key.
- **Usage and Cost Analytics API**: token usage and cost, broken down by model and other dimensions.
- **Spend Limits API**: individual spend limits, which are monthly limits for single members, and spend limit increase requests, which members send when they reach a limit.
- **OpenTelemetry**: streams Claude Cowork events into the observability tools you already use.

An adoption dashboard would draw on the Analytics API, and a cost-by-model report on the Usage and Cost Analytics API. Automation around per-member limits belongs with the Spend Limits API, while monitoring of Cowork activity uses OpenTelemetry.